A startup founder builds a cost dashboard that estimates tokens from the visible text of each request and reply. The figures never match her bill, and one empty reply still shows output tokens.

Anthropic's API bills and rate-limits by token counts, and the beta Messages API (`POST /v1/messages`) reports them in `usage`. Her dashboard should read those counts and stop estimating. The API transforms a request into a format suitable for the model, and the model's output goes through a parsing stage, so the counts do not match the visible content one-to-one. For example, `output_tokens` is non-zero even for an empty string response. The total input of a request is the sum of three fields:

```
total input = input_tokens + cache_creation_input_tokens + cache_read_input_tokens
```

Reading `input_tokens` alone would miss the tokens used to create a cache entry and those read from the cache.